A freelance photographer in São Paulo earns different amounts every month and cannot tell whether he is ahead or behind. He is also weighing whether to buy a new camera. Belvo's listing in the Claude marketplace describes three kinds of help from the Belvo MCP connector, an add-on that lets Claude use a person's own financial information. According to Belvo, users can get a clearer picture of where they stand, understand patterns they might not notice on their own, and think through decisions with answers based on their real numbers. The photographer's uncertainty about his position fits the first, his uneven months fit the second, and the camera purchase fits the third. He adds Belvo as a connector, links his Brazilian bank account, and asks Claude about his money.